An engineer at a telecom company that resells phone service wants a script to load new numbers into Zoom Phone, switch them on, and remove the ones a customer has dropped. The partner-built Zoom plugin in Anthropic's knowledge-work-plugins repository includes a Zoom Phone API reference, `skills/rest-api/references/phone.md`, whose Carrier Reseller tag lists four operations for this work.

Three of them share one path and differ only by HTTP method. Deletion takes the number in the path:

```
GET    /phone/carrier_reseller/numbers           listCRPhoneNumbers
PATCH  /phone/carrier_reseller/numbers           activeCRPhoneNumbers
POST   /phone/carrier_reseller/numbers           createCRPhoneNumbers
DELETE /phone/carrier_reseller/numbers/{number}  deleteCRPhoneNumber
```

POST creates phone numbers, PATCH activates them, GET lists them, and DELETE removes one number. The base URL is `https://api.zoom.us/v2`. Scopes are defined per operation, so the engineer should check the Zoom API Hub page for each operation before implementing it.